The Python SDK method `client.beta.sessions.threads.list` takes a session ID and lets you iterate over all threads of a Claude Managed Agents (beta) session. Each thread exposes `thread.status` and `thread.agent`. The loop below builds a label from `agent.type` when the type is `"advisor"` and from `agent.name` in every other case.

```python
for thread in client.beta.sessions.threads.list(session.id):
    agent = thread.agent
    label = agent.type if agent.type == "advisor" else agent.name
    print(f"[{label}] {thread.status}")
```